The continuation prompt is a last resort for empty `end_turn` responses in the Claude Messages API. Correct the message structure first, with no text after tool results. If empty replies persist, append a new user message and call again, as in this Python code. Don't use it while an async tool call is still running.

```python
if response.stop_reason == "end_turn" and not response.content:
    messages.append({"role": "user", "content": "Please continue"})
    response = client.messages.create(
        model="claude-opus-5-6", max_tokens=1024, messages=messages
    )
```